A property management startup outsources its login to an identity vendor and wonders whether that rules out letting landlords register with a Claude account while adding its connector. Vendor hosting is acceptable for sign-up with Claude from a connector (beta), as long as the startup controls both its authorization endpoint and its login page.

The rest of the access checklist has three items. The developer needs the Admin role in a Claude Console organization. The product needs a homepage on a domain whose control the startup can prove. It also needs a permission screen, meaning the page where a person allows an OAuth client, such as Claude, to access their account with the startup. Before starting, the team should confirm with the vendor that it really controls the endpoint and login page.